**Q: I was on the Max plan using Sonnet 4.5 with the 1M context window in Claude Code. What was I supposed to move to, and would I have lost the long context?**

The changelog for Claude Code 2.1.49 announced that Sonnet 4.5 with 1M context was being removed from the Max plan in favor of Sonnet 4.6, which it called "our frontier Sonnet 4.6 model." Sonnet 4.6 by then had 1M context as well, so the replacement model offered a context window of the same size. The announcement asked users to make the switch themselves in `/model`.